Most of the companies on Hannah's prospect list have no dramatic news. She does bookkeeping for restaurants, and she sees one approaching its usual buying season, one with a redesigned website, and one where nothing turns up at all. She asks whether any of them are worth keeping.

The lead-finder skill in Anthropic's Small Business plugin scores these weaker cases on its 0 to 10 signal scale, which measures evidence that something is happening right now. Seasonal timing that matches the company's buying cycle scores 6, since it is the right time but there is no specific trigger. A recent website or brand refresh scores 5, since the company is investing but the evidence of need is weak. Nothing found scores 2.

That 2 does not remove Hannah's third restaurant by itself. The skill's scoring guide describes it as "Not disqualifying, just cold."